**How does someone actually become a member of a Claude Enterprise organization?**

*Hi all, first week administering Claude Enterprise. I created an invite with the Admin API for a new colleague. Are they a member now? And how would I know what happened to the invitation afterwards?*

They aren't a member yet. People join by accepting an invite, or through your organization's single sign-on where that is configured.

Calling `POST /v1/organizations/invites` sends the person an invitation email, and the invite starts out as `pending`. It turns `accepted` once the recipient accepts. If the `expires_at` time passes first, it reads `expired`; the server assigns that time. To follow its progress, fetch it with `GET /v1/organizations/invites/{invite_id}`, using a key that has the `read:members` scope.